`onSmartSummaryStartRequestReceived` fires in the Zoom Meeting SDK for Windows when another user asks to start Smart Summary, the Zoom feature that produces AI-generated meeting summaries. Its argument is an `IMeetingApproveStartSmartSummaryHandler*`, which offers `GetSenderUserID()` for the requester's ID and `Approve()` or `Decline()` for the answer. The Zoom plugin in Anthropic's knowledge-work-plugins repository shows an override that approves:

```cpp
void onSmartSummaryStartRequestReceived(
    IMeetingApproveStartSmartSummaryHandler* handler) override 
{
    // Another user requested to start smart summary
    if (handler) {
        unsigned int requesterId = handler->GetSenderUserID();
        handler->Approve();  // or handler->Decline();
    }
}
```